**Q: Do I have to look up a different user ID in each Claude Enterprise org to revoke someone's app tokens everywhere?**

No lookup is needed, since a person's `id` is identical in every organization. What changes is the key. The beta Admin API call `POST /v1/organizations/users/{user_id}/sign_out` ends only the OAuth tokens issued for the organization it runs in, so tokens for other organizations survive. Repeat the request once per organization, each time authenticating with that organization's own `write:members` key and passing the same ID:

```python
user = client.beta.organization.users.sign_out("user_01AbCdEfGhIjKlMnOpQrSt")
```

That's the Python SDK, where `client` is an `anthropic.Anthropic()` instance using the relevant organization's key. One category remains even after you cover every organization: OAuth tokens issued to the person's account rather than to an organization keep working, and this request can't end them.